**Q: The repair steps mention connect tokens, yet our tunnel's page in claude.ai has no Connect tokens section at all. Am I looking at the wrong thing?**

That missing section identifies your MCP tunnel as a research preview tunnel. Any one of three signs on the tunnel's page marks it as such: a **Beta** badge, a **Beta token**, or no **Connect tokens** section.

For a research preview tunnel, check your release before touching anything. The Claude Enterprise setup repair steps, such as running setup again or revoking a certificate authority (CA), apply to it only on release 3.0.0 or later. If you run an earlier release, don't use them. Follow the "Upgrading from research preview" procedure, or contact your Anthropic account team.